There are two ways to ask the Claude Messages API for JSON that follows a schema, and they differ in who checks the result. A direct call to `messages.create()` requests the format with `output_config: {format: {...}}`. The recommended alternative adds a step for you, since it validates each response against the schema automatically. That method is `client.messages.parse()` in the Claude SDKs. Both routes use JSON outputs, the part of structured outputs that controls Claude's response format.